`page` is the optional string query parameter that paginates List Session Threads in the Claude API's beta Managed Agents API on Amazon Bedrock. Its value is an opaque cursor, meaning a token that the caller passes back as received, and it comes from the `next_page` field of a previous response. Pagination is forward-only, so the cursor moves on to later results and does not step back. With `$NEXT_PAGE` holding the earlier response's `next_page` value, the follow-up request is:

```
GET /anthropic/v1/sessions/{session_id}/threads?page=$NEXT_PAGE
```